**Refused by an NTLM or Kerberos proxy**

A corporate proxy that uses NTLM or Kerberos to sign devices in turns away a client that knows the proxy's address but holds no credential. In Claude Desktop on 3P, that describes the server of the built-in GitHub connector. To get its requests through, run a forwarding proxy such as Px or Cntlm locally, let it authenticate to the corporate proxy, and direct the OS proxy settings, or `egressProxyUrl` on version 1.44121.1 and later, to it.